Subagent results in Claude Code took on a new form in version 2.1.277. A result now reaches the main agent beneath a header that marks it as subagent output, and the result itself is indented. The reason for the header and indentation is that text inside a subagent's result then cannot pass as the session's own instructions.